**Q: My results line up perfectly with my hypothesis, so I assume `/validate-data` would count that as a good sign?**

It treats that as a red flag. The `/validate-data` skill in Anthropic's Data Analyst plugin says results that perfectly confirm the hypothesis warrant investigation because "reality is usually messier."

The skill gives reasons for several of its other red flags as well. Counts or sums that are exact round numbers suggest a filter or default value issue. Rates exactly at 0% or 100% may indicate incomplete data. Identical values across time periods or segments suggest that the query is ignoring a dimension.